**What does `prefix_binding_mismatch` want from me?**

*Our chat backend assembles `messages` by hand and sometimes compacts old turns. While testing Claude Fable 5.2, I'm seeing `prefix_binding_mismatch` entries. Can they wait?*

Fix all of them. On Claude Fable 5.2, editing earlier messages, rebuilding `system` or `tools`, or compacting on the client between requests invalidates the thinking blocks that follow the changed content. A later request that sends such a block back gets a 400 error, or the API drops the block if `prefix_mismatch_behavior` is `"drop_block"`. Any code that builds the `messages` array itself should be tested against `claude-fable-5-2` for such edits, with every `prefix_binding_mismatch` entry resolved. After that, keep the conversation history append-only: add new turns at the end and leave earlier content as it was.